Responsiveness down to mobile, visible keyboard focus, respect for reduced motion, visual accessibility and harmonious color palettes are five baseline requirements that Claude is expected to meet in frontend work without announcing that it has met them. Together they form what the frontend-design skill calls a quality floor. That skill ships in the Frontend Design plugin in Anthropic's claude-plugins-official repository on GitHub.